`name`, when included in a `POST /v1/user_profiles` request on the Claude API, should be the end customer's real-world name. For a company, use its legal name if you know it:

```json
{ "name": "Example Logistics, Inc." }
```

A separate rule covers the user profile as a whole, not just this field: keep protected health information (PHI) out of it, since the user profiles API isn't a HIPAA-eligible service.